**Q: Midway through a really long planning chat, Claude said it was "organizing its thoughts." That made me nervous. Did it just throw away the beginning of our conversation?**

Nothing was thrown away. "Organizing its thoughts" is a sign of automatic context management, which runs on paid Claude plans (Pro, Max, Ultra, Team, Enterprise) when code execution is enabled. As a conversation gets close to the context window limit, Claude summarizes earlier messages so that new content fits.

Your full chat history is preserved during this process, and Claude can still reference it even after the earlier portions have been summarized. You may occasionally notice the same thing in other long conversations. One side effect to know about is that longer conversations that trigger automatic context management use more of your usage limit.